In a tool loop on the Messages API, a system reminder can be set to stop reaching the model as soon as the next batch of tool results is sent. This works because a user message holding only `tool_result` blocks is still a `role: "user"` message, and the reminder is delivered only as long as no user message follows it. To get this turn-scoped behavior, send the beta header `mid-conversation-system-clear-at-2026-08-21` and give the `role: "system"` message the setting `clear_at: "next_user_message"`.